To review which Compliance Access Keys once had access, or to find leftovers to clean up, you need a listing that keeps old keys. A deactivated key is recognizable by `is_active: false`. A key whose sole scope is `read:compliance_org_settings` is also shown, although the scope is retired and grants nothing today. Both kinds are retained in the `api_keys` array that the Compliance API returns from its effective organization settings endpoint.